Suppose a project has a git policy script that should run when Claude issues `git` commands in Claude Code, rather than on each shell call. A matcher of `Bash` alone would fire for every `Bash` tool call, because on `PreToolUse` the matcher filters only by tool name. Adding an `if` field to the handler, with the permission-rule pattern `Bash(git *)`, narrows it by arguments as well. Treat this narrowing as best-effort rather than as enforcement.

```json
{"hooks": {"PreToolUse": [{"matcher": "Bash", "hooks": [{"type": "command", "if": "Bash(git *)", "command": "\"$CLAUDE_PROJECT_DIR\"/.claude/hooks/check-git-policy.sh"}]}]}}
```